"Uses" or "may use" is the wording that tells two Claude Tag API errors apart by their message alone. The API, a beta for Claude Enterprise organizations only, can refuse a Bundle change with "{field}: entries cannot be added through this API for an organization that uses customer-managed encryption keys" or with "this API stores no {credential or domain} for an organization that uses customer-managed encryption keys", where braces stand for varying text. Both belong to `cmek_operation_unsupported`. If either one says "may use" instead, the code is `cmek_not_ruled_out`.